Setting up and reviewing projects and tasks from Claude is covered by eight listed tools. Three carry list names: `list_projects`, `list_tasks` and `list_project_assignments`. One concerns budgets, `get_project_budget`. The remaining four are named for creating, adding or assigning: `create_project`, `create_task`, `add_task_to_project` and `assign_user_to_project`. They belong to the Harvest plugin in the Claude marketplace.